Customer-managed encryption keys (CMEK) is an optional feature in which Anthropic encrypts certain data that Claude stores at rest with a key held in the customer's own AWS KMS, Google Cloud KMS, or Azure Key Vault. Turning it on requires an eligible organization. To have CMEK enabled, that organization contacts its Anthropic account team.